"Language That Works" and "Language to Avoid" are two sections of the guideline template in Tribe AI's Brand Voice plugin for Claude Cowork that depend on transcript data. The first holds top phrases, questions that engage and objection handling patterns, while the second lists anti-patterns. The template's usage notes say to omit both if transcript data is unavailable. They add that when only documents are available, with no transcripts, this should be noted in the metadata, which the template heads "Generation Metadata".